# Worked example: reading latency fields on a TypeScript Agent SDK result

A developer using the TypeScript Agent SDK wants to know why an answer felt slow. The final `SDKResultMessage` has `subtype: "success"`, which matters because these four timing fields exist only on the success arm of the type. The values below are made up for illustration:

```typescript
const timings = {
  time_to_request_ms: 180,
  ttft_stream_ms: 900,
  first_content_frame_ms: 1100,
  ttft_ms: 3400,
};
```

`time_to_request_ms` says that 180 ms passed between the start of the turn and the moment Claude Code sent the API request. This field requires Claude Code v2.1.162 or later.

`ttft_stream_ms` says that the response stream opened after 900 ms, at the first `message_start` stream event.

`first_content_frame_ms` puts the first `content_block_start` or `content_block_delta` event at 1,100 ms. Thinking blocks count as content here, so the block seen at that moment may be thinking. Agent SDK v0.3.260 or later is required.

`ttft_ms` is time to first token, but it is measured when the first complete assistant message arrives, here at 3,400 ms. `ttft_stream_ms` is the lower of the two, and the difference is time spent streaming the first message: 3,400 − 900 = 2,500 ms. Most of the wait in this example was streaming.

The developer also looks for `first_stream_post_ms`, `first_stream_post_ack_ms` and `first_stream_post_wall_ms` and finds none. These three (Agent SDK v0.3.260 or later) time the upload of the turn's first stream event. Claude Code records them only in sessions that it streams to claude.ai, such as cloud sessions, and results yielded by `query()` don't include them.